Devon, a university IT technician, added two new settings to the configuration that his server sends to Claude Desktop, and neither had any effect. One listed the sites that may receive a machine's certificate. The other enforced which organization people sign in to.

Both keys arrived in Claude Desktop v5.11492.0 (2026-11-12), and each was read from one place only.

`builtinBrowserClientCertificateHosts`, the list of sites allowed a client certificate in the built-in browser and preview panes, was read at launch from machine-wide device management. A value in a local configuration file, in per-user Windows policy, or served by a bootstrap server or the Admin Console was ignored.

`enforceConsoleSignInOrgList`, which enforces Required organization for Claude Console sign-in, was read from a device profile only. Values from a local file, a bootstrap server or the Admin Console were ignored. Devon had to move both keys into device management.